`agent_id` is the only path parameter of List Agent Versions, a beta Managed Agents endpoint in the Claude API. It is a string, and it holds the ID of the agent whose versions the call lists. The value fills the placeholder in the route:

```
GET /v1/agents/{agent_id}/versions
```

An agent ID looks like `agent_011CZkYpogX7uDKUyvBTophP`, the `id` shown in the endpoint's example response.